Nadia maintains a TypeScript service that walks warehouse staff through multi-day inventory audits with Claude. Each deployment restarts the process, and she has been pasting earlier exchanges into a fresh prompt so that Claude can catch up. Her project is pinned to TypeScript Agent SDK 0.2.x and uses the experimental V2 session API.

Session resume replaces that workaround. In V2, a conversation could be picked up later from the session ID of a previous interaction, which suited long-running workflows and conversations that had to survive application restarts. Nadia saves the ID and passes it to `unstable_v2_resumeSession` after the restart.

The V2 session API is no longer supported: 0.2.x is the last version to include it, and 0.3.142 removes it. After upgrading, she continues a saved session through the `query()` API with `options.resume`.